**Fixing `not yet supported in a marketplace entry`**

Claude Code reports an error like this one for a plugin whose `marketplace.json` entry supplies its hooks as a file path or as an array. Two fixes are available. File-based hooks can move into the plugin itself, either in `hooks/hooks.json` or in `plugin.json`. To keep hooks in the marketplace entry, write the entry's `hooks` field as an inline object that maps each hook event name to an array of matchers.